A site reliability engineer named Tomás wants to find an error string that Claude printed an hour ago. He presses `Cmd+f` in his terminal, then tries tmux search, and neither turns up the older text.

He is running Claude Code with fullscreen rendering, the research-preview mode that draws the interface on the terminal's alternate screen buffer, the way `vim` or `htop` does. The conversation lives in that buffer and not in the terminal's scrollback, which is why his usual search tools come up empty.

The replacement starts with `Ctrl+o`, which opens transcript mode. From there Tomás has two choices. Pressing `/` lets him search the conversation for his error string. Pressing `[` writes the conversation out to the terminal's scrollback instead. For his case, `Ctrl+o` followed by `/` and the error text is the direct route.